**Q: My understanding is that when you fine-tune Claude 3 Haiku on Bedrock, the training data stays in your own AWS environment. Correct? And does tuning make the model less safe?**

Your understanding matches what Anthropic published on July 10, 2024: proprietary training data used to fine-tune Claude 3 Haiku in Amazon Bedrock remains within the customer's AWS environment. On the second point, Anthropic says its fine-tuning technique preserves the low risk of harmful outputs that characterizes the Claude 3 model family. Anthropic grouped these two points together as the "safe and secure" benefit of fine-tuning.